`setup` is one of the two skills in the JuzPost - Social Media Scheduler plugin for Claude. It connects or reconnects JuzPost, a social media scheduler, and it picks the workspace. The skill also answers the question "what can JuzPost do". In addition, `setup` handles problems with the JuzPost tools that involve sign-in, a disconnected connector, the workspace or access.